**What changes when porting a Create Deployment call between platforms?**

*I maintain a script that creates Managed Agents deployments and want one code path for Anthropic's API, AWS and Google Cloud. Will I need three payload builders?*

One will do, going by Anthropic's examples for Create Deployment in the Managed Agents beta. All three send an identical JSON body plus `anthropic-version: 2026-10-21` and `anthropic-beta: managed-agents-2026-04-01`. Only the URL, the authentication and the workspace handling vary:

- **Direct Claude API:** `api.anthropic.com`, with your API key as a bearer token. The example names no workspace.
- **Claude Platform on AWS:** `aws-external-anthropic.$AWS_REGION.api.aws`, signed with SigV4. The workspace goes in the `anthropic-workspace-id` header.
- **Google Cloud (Anthropic managed):** `claude.googleapis.com`, with a `gcloud` access token as the bearer. The workspace ID sits in the URL path.